A bookkeeper who has a personal account joins a firm that provides one through work. While comparing the two, he notices that the line about training the company's models reads differently and wants to know what the difference is. Anthropic's pricing page has a row called Model training for each Claude plan.

On the individual plans, Free, Pro, Max and Ultra, the entry is "Opt-out," meaning the user takes the step of opting out. On Team, Enterprise (self-serve) and Enterprise (sales-assisted), the entry is "None by default." The line falls between individual and organization plans, and paying more as an individual doesn't move it: Ultra has the same "Opt-out" entry as Free. His personal Pro account is opt-out, and his firm's Team account has no model training by default.